REVIEW.md in Anthropic's anthropic-sdk-rust repository names three Rust patterns that reviewers of hand-written code should not report. The first is a `_` arm in a `match` that passes over kinds of block or event that the code has no use for. The second is `clone` of a `Client` or of a resource handle. The third is reading a `serde_json::Value` by key, which gives `null` and does not panic.